A single task prompt sent to the Claude API can set off a long chain of follow-up work, frequently tool use, until the accumulated history risks exceeding the context window. A similar pressure builds in a multi-turn chat that one user keeps open over a long stretch of time. Both situations call for older context to be summarized automatically once the conversation reaches a set number of tokens. They are the ideal cases for threshold compaction, a beta feature on Claude Platform.